**When a backend rejects tool calls that Claude wrote**

A backend that validates tool calls from the Messages API sometimes turns away input that Claude itself produced. Two typical causes are a quoted number, such as `"2"` in a field typed as an integer, and an omitted required field. These errors occur because a tool's `input_schema`, the JSON Schema describing its input, is usually followed but is unenforced by default. The fix is to add `"strict": true` to the tool definition, which enables strict tool use. Refusals, responses truncated at `max_tokens`, and case changes in `enum` or `const` strings remained exceptions as of October 2026.